**Asking Claude for context that can go straight into an embedding**

Text that will be prepended to a chunk and embedded should be brief and free of extra commentary. The prompt therefore states its purpose, better search retrieval, and tells Claude to reply with the context alone. The whole document comes first and the chunk second, each in its own tags. This is the contextualization prompt for Contextual Embeddings in the September 13, 2024 Claude Cookbook guide, shown here as Claude reads it:

```
<document>
{doc_content}
</document>

Here is the chunk we want to situate within the whole document
<chunk>
{chunk_content}
</chunk>
Please give a short succinct context to situate this chunk within the overall document for the purposes of improving search retrieval of the chunk.
Answer only with the succinct context and nothing else.
```